The Executive Summary of the prep doc built by the pre-meeting skill in Anthropic's Claude for Financial Advisors plugin runs to two or three sentences, written for the advisor to read before walking in. It covers where the household stands and what the meeting is likely to turn on. It makes no call on whether the portfolio suits the household. Claude's chat reply opens with this same summary, and the skill rules out writing a second one for chat.